Rate limits in the Claude Console is the page, found at `https://platform.claude.com/spending/rate-limits`, that displays an organization's per-minute allowance on the Claude API. Rate limits are the maximum requests per minute (RPM) and tokens per minute (TPM) for the organization's usage tier. The monthly cost cap is a different kind of limit, and it is viewed on the separate Spend limits page.